**Q: We run several organizations in one Claude for Government tenant. Can a script pull usage for all of them so that nobody has to click through the portal?**

Yes, with a tenant usage key. Claude for Government release 2026.12.16.1 added tenant usage keys, in beta: keys with which a script can read usage and estimated cost across the organizations in your tenant through the Analytics API. The script can read the figures as one total or by organization.

There is one prerequisite. The keys need the **Tenant usage keys** setting, which arrived in the same release and is off by default, so it has to be turned on before your script can use a key.